**Does going back one version have side effects?**

*Our company plugin on Claude Enterprise has always served whatever is newest. I'd like to drop back to last week's version for a day, then return to normal.*

Dropping back is easy, but "normal" does not return. In the Plugins API, you call `POST /v1/organizations/plugins/{plugin_id}` with `served_version_id` set to the earlier version; promoting a later version is the identical call with a different ID. It works on organization-owned plugins, with a `write:plugins` Enterprise Admin API key.

Choosing a version pins the plugin (`served_version_pinned: true`), and a pin is permanent. You can pin again to the same version or another one, but never unpin. From then on, new versions from the API or a Git synchronization are stored unserved until someone chooses them.